# Troubleshooting Postgres connections in the Claude apps gateway

Each symptom below is addressed by an optional field in the `store` block of `gateway.yaml`, the block that connects the Claude apps gateway to PostgreSQL. The gateway reads the file once at startup, so restart it after an edit.

## Connection attempts time out when a new instance starts

The gateway waits 5 seconds by default when it opens a Postgres connection. Raise `connect_timeout_seconds` to allow more time. The value is a whole number between `1` and `60`, and the gateway server must run Claude Code v2.1.274 or later.

## `/readyz` stops reporting ready as soon as Postgres goes quiet

That is the default behavior, because `readiness_grace_seconds` starts at `0`. The field is the number of seconds the `/readyz` endpoint continues to report ready after Postgres stops answering. It accepts whole numbers from `0` to `3600` and needs Claude Code v2.1.282 or later on the gateway server. The gateway's "Outage behavior" guidance explains how to choose a value.

## The pool is too small after turning on spend limits

Spend limits add a few database operations to each inference request, while `max_connections` gives each replica a pool of only `5` connections unless you change it. Increase it when the database is dedicated and under load, and check the new number against the "Size the connection pool" guidance before deploying.

The three fields together, with illustrative values:

```yaml
store:
  postgres_url: ${POSTGRES_URL}
  connect_timeout_seconds: 15
  readiness_grace_seconds: 30
  max_connections: 10
```